# Skills That Live in a GitHub Repository

Claude Managed Agents (beta `managed-agents-2026-04-01`) can pick up skills from your codebase. A skill is a directory of instructions and supporting files that teaches an agent a specialized workflow. When a session mounts a repository through the `github_repository` resource, the platform scans the `.claude/skills` directory at the repository's root as the session starts. Every skill found there becomes available to the agent.

Discovery shows the agent three things about each skill: its name, its description and its path in the sandbox. The full content comes later. When a task matches a skill, the agent reads that skill's `SKILL.md`, along with any scripts or resources the skill ships. The file follows the same format as the `SKILL.md` of a custom skill uploaded through the Skills API.

The layout rule is strict. Each skill needs its own directory, exactly one level below the root `.claude/skills`, in the form `.claude/skills/<skill-name>/`. These locations are not discoverable:

- `.claude/skills/SKILL.md`, which has no skill directory around it.
- `.claude/skills/tools/code-review/SKILL.md`, which is nested too deep.
- A `skills/` directory that sits outside `.claude`.
- A `.claude/skills` directory within a package subdirectory.

The last case has a qualification. Skills under a package subdirectory are missed by the scan at session start, but they can still surface when the agent reads files in that subtree.

Repository skills are available only in cloud sandboxes. A self-hosted sandbox does not support `github_repository` resources, so it has no way to load them.